An engineer at a craft-beer distributor built an email filter that pages her if Anthropic writes to say an alert was lost or an alert URL was switched off. The filter has never fired.

It has nothing to catch. For organization webhooks (beta, Claude API), Anthropic sends no notice when it drops an event, disables an endpoint, or skips an event for a disabled endpoint. A scheduled catch-up does the job instead, and it begins by confirming that the endpoint's `state` is `enabled`. In Python, with an Admin API key in `ANTHROPIC_API_KEY`:

```python
client = anthropic.Anthropic()

for endpoint in client.beta.organization.webhooks.list():
    print(f"{endpoint.id}: {endpoint.url} ({endpoint.state})")
```

If Anthropic disabled an endpoint, its `disabled_reason` field says why. The catch-up then inspects the resources behind each event group in use: user profiles, encryption keys, or storage buckets.